As a workaround for long silent waits, a patent-search product shows canned lines like "Still working" on a timer while its Claude Sonnet 5.6 agent calls tools. The designer would prefer real status notes.

Claude Sonnet 5.6 writes progress updates between tool calls, but longer ones arrive in `thinking` blocks, which are textless by default. Two changes surface them. First, set `display` in the thinking configuration:

```json
"thinking": { "type": "adaptive", "display": "updates" }
```

The `"updates"` value needs the `thinking-display-updates-2026-08-18` beta header and returns a summary of each update. The alternative, `"summarized"`, adds reasoning summaries.

Second, have the interface show `text` blocks and any `thinking` block that isn't empty, keeping the order in which they arrive. The team can also add a line to the prompt asking the model for progress updates.